Google Cloud users lose no models for compaction and preserved thinking. Claude Models on Google Cloud (Google managed) lists the beta under the Messages API for the same set the Claude API does: Claude Fable 5.2 and 5.1, Claude Mythos 5.2 and 5.1, Claude Opus 5.6 and 5.5, Claude Sonnet 5.6 and 5.5, and Claude Haiku 5.5. The feature covers conversations in which the API writes a summary of older messages and the thinking blocks in kept turns can stay valid.